**Q: We're drafting a device study with Anthropic's clinical-trial-protocol skill. I assume it always writes out the full dose modification tables, even for us?**

It doesn't. The skill, from the anthropics/healthcare repository, generates protocol Section 6.2 Dose Modifications (about 300 lines) only when the intervention requires dose modifications. Its examples are complex chemotherapy, immunotherapy, and targeted therapy with known toxicities. For simple interventions, devices, or fixed-dose drugs without modifications, Claude is told to state this instead:

"No dose modifications are planned for this study. If unacceptable toxicity occurs, study intervention will be discontinued per Section 7."

A device protocol such as yours therefore gets that statement, which points to the discontinuation procedures in Section 7.